**One strict formatting rule for two models?**

*Our router sends traffic to Claude Fable 5.1 and Claude Sonnet 5.6. Both get the same long instruction that forbids bullets and most Markdown. Fine to leave as is?*

Adjust it per model, because a strict anti-Markdown prompt can suppress structure that the content needs, and these two models get there for different reasons. Claude Fable 5.1 formats sparingly on its own, so on that route either remove the instruction or replace it with a shorter formatting rule. Claude Sonnet 5.6 follows formatting instructions very closely. If you want lists in its answers, take out the rules against lists from the prompt that it receives.